Two unfamiliar failures show up in the logs of a public library's reading-list generator, and neither contains any text from Claude. One has status 429 and the other 529.

Both come from schema compilation in structured outputs. When a request carries a JSON output schema, the Claude API compiles it first, and that step can fail before Claude runs:

* **429 `rate_limit_error`**, error code `schema_compilation_rate_limit_exceeded`: the organization has used up its share of compile time. Retry later, or send fewer different schemas.
* **529 `overloaded_error`**: the API is busy compiling schemas. Retry later.

The status depends on the platform. On Amazon Bedrock and on Claude Models on Google Cloud (Google managed), running out of compile time produces a 529 error in place of the 429. A handler deployed there should read a 529 as either cause.